**Q: Our team records interviews on several different platforms, so I figured Quillit only works with data captured in one tool. Is that a limitation?**

A: Anthropic's case study says otherwise. Quillit, the Civicom product that uses Claude for qualitative research, can accommodate the combination of all types of research data, regardless of the platform used to capture it. One Quillit client quoted in the case study praised this flexibility: "Once oriented, Quillit is very easy to use. I like the ability to segment responses in an easy way and with a single file. I like that it will accommodate multiple file types."